**Where `expires_at` and `reverts_to` appear in a spend summary**

An expiry timestamp (`expires_at`), a `reverts_to` value such as `{"amount": "50000", "type": "amount"}` and a `spend_limit_increase_request_id` appear together in the example output of the Claude API's List Spend Limit Increase Requests endpoint, `GET /v1/organizations/spend_limit_increase_requests`. Nearby, two objects each pairing `type` `"user"` with a `user_id` are labeled `scope` and `source`. All of them live under `spend_summary`, and the object that wraps the first three fields is `auto_raise`.